**Counting real answers in a finished batch**

A job sends 500 requests as a Claude API batch, sees zero errors, and later finds that a dozen results contain no answer. Refusals explain such a gap, because a declined batch request isn't reported as an error. Going through the results and comparing each `stop_reason` with `refusal` finds them, after which they can be gathered and sent again. The check has to run on the results that look fine, since refused batch requests are marked `succeeded`.